**Q: Halfway through a tool run I'd like to switch to a different model or raise the token limit. Can I change parameters on an existing runner, and is anything off limits?**

Use `setMessagesParams()` on the `BetaToolRunner`, the beta tool runner in the Anthropic TypeScript SDK. It updates the conversation parameters and accepts either new parameters or a mutator function, which receives the previous parameters and returns the updated ones:

```ts
// New parameters
runner.setMessagesParams({
  ...runner.params,
  model: 'claude-haiku-5-5',
  max_tokens: 500,
});

// Mutator function
runner.setMessagesParams((prevParams) => ({
  ...prevParams,
  max_tokens: prevParams.max_tokens * 2,
}));
```

`system` and `tools` cannot change during a run unless the runner was created with `thread: false`. That option makes `anthropic.beta.messages.toolRunner()` send the whole history with every request instead of keeping the conversation in its default message thread.